Seeing her group listed in a migration plan, a documentation writer named Aiko pictures moving repositories and rebuilding a schedule. She wants to know what was really being asked of her fellow contributors.

SEP-1302 (created 2025-08-05, Final), the proposal that formalized Working Groups and Interest Groups in Model Context Protocol governance, used the word narrowly. "Migration" of an existing group involved only acknowledging the SEP and the expectations placed on that group, plus a methodology for possible eventual retirement. In some cases the plan called for immediate retirement instead. The listed path was a suggestion: after the SEP's approval, each group was to be pinged to confirm it was on board. Aiko's group therefore had to recognize its expectations and confirm the plan when asked. Because the SEP is preserved as a historical record, it shows the accepted design rather than later developments.